In a monorepo, Daniel adds separate instructions for the payments folder. He runs `/context all` from the repository root in Claude Code, doesn't find the file under **Memory files**, and concludes that it's broken.

The absence is expected. A `CLAUDE.md` in a subdirectory of the working directory loads on demand, not at launch, so that list leaves it out. The sign to watch for is a `Loaded` line with the file's path, which appears in the terminal at the moment the file loads.

To test a new subdirectory file properly, Daniel creates it from his shell instead of asking Claude to write it. He then asks Claude to read some file in the payments folder and checks the terminal for the `Loaded` line.